Enterprise Search is the Claude feature that searches across an organization's connected data sources from within Claude. A member of a Claude Enterprise organization uses it to look through the company sources that have been connected. It differs from web search, which supplements Claude's knowledge with current information from the web, and from chat search, which looks through past conversations.